`ZOOM_ZAK` is the host authorization token among the environment variables for a macOS Zoom Meeting SDK app. The macOS Meeting SDK reference in the Zoom plugin, which is part of Anthropic's knowledge-work-plugins repository, gives its requirement as "Host start": it is needed when a host starts a meeting. The token is obtained through the Zoom REST API token flow.